An organization whose developers want to reach Claude models through Microsoft Foundry has a dedicated offering for that route, called Claude in Microsoft Foundry. A Claude Enterprise administrator sorting through Microsoft-related options can tell them apart by purpose: the Foundry offering is for model access, while connecting Outlook, OneDrive or Teams is the job of the Microsoft 365 connector.